An `mcp_oauth` credential stored in a Claude Managed Agents vault can stop refreshing, either because the OAuth server responds with an irrecoverable error or because the refresh token is not valid. An application that wants notice of this condition without polling subscribes its webhook endpoint to `vault_credential.refresh_failed`, one of the vault events in the Managed Agents beta.